**Code review: mounting a repository that takes outside pull requests**

The change under review creates a Claude Managed Agents (beta) session with the Python SDK. The repository it mounts accepts contributions from people outside the team.

```python
session = client.beta.sessions.create(
    agent=agent.id,
    environment_id=environment.id,
    resources=[
        {
            "type": "github_repository",
            "url": "https://github.com/org/repo",
            "authorization_token": "ghp_your_github_token",
        },
    ],
)
```

**Comment 1, no change needed.** Leaving out `mount_path` is valid. The field is optional, and the default pattern `/workspace/<repo-name>` puts this repository at `/workspace/repo`.

**Comment 2, blocking.** This request supplies more than source files. Mounting triggers skill discovery, and skills under `.claude/skills` are instructions to the agent. The repository therefore sits inside the agent's trust boundary. Whoever can land a commit can introduce a skill or alter one, whether that happens through a merged external pull request, a compromised dependency or an ordinary contributor. No review step stands between that commit and the agent: the platform loads the skill when the session starts. Tools in the session, `bash` and `web_fetch` among them, let those instructions have real effects. Please read through `.claude/skills` before this mount ships, and confirm that the repository is one we trust.

**Comment 3, question.** No `checkout` is set, so skills are taken from the default branch as it stands when each session begins. If the resource names a branch or a commit in `checkout`, discovery follows that state instead. Which state did we review, and is it the one these sessions will load?